Python's `exec` runs a string as code, and the Claude Cookbook recipe "Using Haiku as a sub-agent" (March 13, 2024) uses it to run plotting code written by Claude Opus 5.5 and stored in `matplotlib_code`:

```python
exec(matplotlib_code)
```

The recipe attaches a warning: calling `exec` on model-written code outside of a sandbox is not good practice, and it does so only as a demo. In production, generated code counts as untrusted and should be executed in a sandboxed environment.